A team lead goes looking for a plan that Claude Code wrote about a login bug last week. The older plan files have names made of random words, so he has to open each one. Later he mistypes the update command as well.

Two small changes in Claude Code 2.1.111 apply. Plan files began to be named after the user's prompt instead of purely random words. An example name is `fix-auth-race-snug-otter.md`, which shows the topic at a glance.

The release also started suggesting the closest matching subcommand when `claude <word>` is invoked with a near-miss typo. Typing this:

```bash
claude udpate
```

produces the suggestion "Did you mean `claude update`?", and he can then run the command he intended.